Input reaches an agent in Claude Managed Agents as a list of typed event objects addressed to one session. A message from the user, an interruption, an approval decision and a custom tool's result all travel this way, told apart by their `type` value. Over raw HTTP, the application posts them to the route below with the session's ID in the path:

```
POST /v1/sessions/{id}/events
```

Python code does the same job through the SDK's beta namespace, putting the event objects in the `events` list:

```python
client.beta.sessions.events.send(session.id, events=[...])
```